Bringing an existing Claude Tag Slack workspace or channel under Terraform can erase stored settings, and the plan's warning won't show which values are at stake. A workspace loses omitted settings (`enabled`, `instructions`, `model`, `environment_id`, `guest_policy`) on its first apply in every case, while a channel loses them when it was set up beforehand. With the Anthropic provider and the beta Claude Tag API for Claude Enterprise organizations, the way to view and preserve those values is to import the channel or workspace before that first apply.